Before sending an enrollment link, a Claude Platform vendor should ask whether the customer needs zero data retention (ZDR) and has a good chance of qualifying. Three questions follow. Can Anthropic verify from public records that it's an established company? Does it hold a direct agreement with the vendor? Is the vendor's product used for the company's own internal business use? Every answer has to be yes for the end-customer ZDR application to Anthropic to fit.